**I'm adding a config lint rule that compares `max_tokens` with `task_budget.total`. Which direction should the inequality go?**

Skip the rule, because neither direction is required. The two values are independent since they measure different spans. A task budget (beta on the Messages API, header `task-budgets-2026-03-13`) is an advisory allowance for a full agentic loop, which can include many requests. The `max_tokens` parameter is a hard cap on each single request.

A budget of 128000 with `max_tokens` at 64000 is allowed, and so is a budget of 64000 with `max_tokens` at 128000. If you want something useful to lint, check that `task_budget.total` is at least 20,000 tokens, since smaller values return a 400 error.